Any chatbot is enough for the hands-on practice in one of Anthropic's Claude Academy courses, even though its examples are shown in Claude.ai. A shop owner who already uses a different AI chat tool can follow along with it. Having some such tool at hand is recommended for learners enrolling in "AI Fluency for small businesses."